**Why a C# Stream from the Claude API Behaves Like a Request, Not a Value**

Most C# variables hold data that can be read many times at no extra effort. The object returned by `client.Messages.CreateStreaming(parameters)` in the Claude API C# SDK works differently. It holds no cached reply, and each pass over it sends another request to the API. Code should therefore go over a given stream once, and everything the program needs has to come out of that single pass.

The first thing most programs need is the finished `Message`, meaning the whole reply with its content, tool inputs, stop reason and usage. A stream delivers the reply in incremental pieces called deltas, but joining them by hand is the wrong approach, because the SDK builds the `Message` itself. A program that wants nothing else can spend its one pass like this:

```csharp
var message = await client.Messages.CreateStreaming(parameters).Aggregate();
```

Other programs also react to events as they arrive, for example to display text live. For them the single pass must do two jobs, which is the purpose of `MessageContentAggregator` (an SDK helper that gathers events into the final message). It is handed to `CollectAsync`, and it collects each event as the loop reads it:

```csharp
var aggregator = new MessageContentAggregator();
await foreach (RawMessageStreamEvent streamEvent in client.Messages.CreateStreaming(parameters).CollectAsync(aggregator))
{
    // handle streamEvent here
}
Message message = aggregator.Message();
```

These two listings are alternatives. A program that loops over a stream to show its events and afterwards calls `Aggregate()` on the same stream has made two passes, and so it has sent two requests.